Steepener, flattener, butterfly and swap spread trades are the four kinds of opportunity that the LSEG plugin for Claude looks for on a swap curve, judged by comparing current levels with historical norms. Three metrics describe the curve's shape: two slopes, 2s10s and 5s30s, and one butterfly, 2s5s10s, where the digits are tenors in years. Both the metrics and the trade ideas come from the step "Synthesize Curve Strategy Views" in the `/analyze-swap-curve` command.